Recurring bookings are the next feature for a dog-walking marketplace, and they reach into the scheduler, the billing code and the mobile screens. Burned before by half-finished output, the developer plans to hand the work over one file at a time and inspect each piece for empty functions.

That caution does not play to Claude Opus 5's strengths. The model is strongest on difficult coding tasks: multifile features, larger refactors and end-to-end feature work. It completes full tasks rather than leaving stubs or placeholders, meaning shells of code with the real logic missing.

Claude Opus 5 performs best when it receives the complete task specification up front and is then left to run. The developer therefore writes out the whole feature in the first message, including repeat rules, cancellation behavior, charges and screen changes, and lets the model carry it from start to finish.